**Why an unopened artifact can disappear on Enterprise**

A Claude artifact left unopened long enough may be deleted for good. Projects and design systems brought over from standalone Claude Design are exposed as well; their clock runs from the move date, and each open or edit resets it. The length of that window is the custom data retention period that an organization sets on its Enterprise plan, which can cover artifacts.